**Q: What really happens under the hood when the Anthropic SDK "federates"? Am I supposed to write the OAuth part myself?**

You don't write it. Workload Identity Federation (WIF) on Claude Platform is a trade: your workload presents the OIDC JWT that its identity provider issued, and it receives a short-lived Anthropic access token in return. The exchange is a JSON request to `POST /v1/oauth/token` that uses the `jwt-bearer` grant from RFC 7523, so `grant_type` is `urn:ietf:params:oauth:grant-type:jwt-bearer` and the JWT travels in `assertion`.

The SDK puts that request together from environment variables. You supply `ANTHROPIC_FEDERATION_RULE_ID`, `ANTHROPIC_ORGANIZATION_ID` and either `ANTHROPIC_IDENTITY_TOKEN_FILE` or `ANTHROPIC_IDENTITY_TOKEN`. Add `ANTHROPIC_WORKSPACE_ID` if the federation rule is enabled for all workspaces or for more than one.